**Claude Agent SDK and other changes in Claude Code 2.0.0**

The Claude Agent SDK is the name that the Claude Code SDK took on in Claude Code 2.0.0; the release note reads "The Claude Code SDK is now the Claude Agent SDK." That version of Anthropic's coding tool also added the `--agents` flag, which adds subagents dynamically. It removed the `claude config` command (the changelog says "unshipped"), and it made the Tab key toggle thinking, with the choice staying sticky across sessions.